Leila, a backend developer at a travel agency, already sends requests to Claude from her code. Her next ticket is to have Claude work with the agency's own fare lookup, and she wants focused training on that one subject without sitting through a long survey course.

Claude Academy offers a Claude Platform course dedicated to it, called Tool use with the Messages API. It contains 9 lessons and 1 quiz. That makes it much smaller than Building with the Claude API, which also covers tool use but as one topic among several across 67 lessons and 8 quizzes. Leila can find Tool use with the Messages API in the "Learn more" list on the Claude Platform page at academy.claude.com/products/platform.